The effort level passed to Claude Code's `/code-review` command trades coverage for confidence. At `low`, the review reports the findings it is most confident in, which means fewer false positives. At levels from `medium` through `max`, the review broadens its coverage. The level is typed after the command and before any review target, such as a path or pull request number:

```text
/code-review high
```